A policy analyst at a transport consultancy built a Python agent that reads long online consultation reports. The passage she needs sits far down one page, behind an introduction she wants the agent to pass over.

The Claude Agent SDK for Python includes a built-in tool named `WebFetch` that handles this. Its input has a `url` string, the address to fetch content from, and a `prompt` string, the prompt to run on the fetched content. A third, optional integer called `offset` gives the number of characters to skip from the start of the page.

```python
{
    "url": "https://example.com/rail-consultation",
    "prompt": "List the proposed fare changes",
    "offset": 40000,
}
```

Skipping ahead depends on the version she has installed: `offset` requires Python Agent SDK 0.2.164 or later. The value counts characters, so 40000 here means the first 40,000 characters.